**Q: I'm new to M&A diligence. When the corporate-legal plugin in Anthropic's claude-for-legal repository sends contracts to a tool like Luminance, what actually happens, and what comes first?**

The ai-tool-handoff skill runs the handoff in four steps: prepare the batch, load it (or instruct whoever does the loading), quality-check the output, and apply a judgment layer to the clauses found.

Preparation has three parts. The documents for the batch are identified from the VDR inventory, the VDR being the deal's virtual data room. The extraction targets, meaning which clause types to look for, are specified from the practice profile at `~/.claude/plugins/config/claude-for-legal/corporate-legal/CLAUDE.md`. Finally, the materiality threshold is noted so that the tool's output can be filtered.